**Three status nudges sent, Claude Sonnet 5.5 still quiet. Keep firing? And can I delete the failed ones?**

No to both. When a turn stays quiet, stop after two or three progress reminders. Each one is text from your harness that arrives after tool results, and Claude Sonnet 5.5 can treat frequent text in that position as a possible prompt injection, meaning malicious instructions that arrive through content it reads.

The reminders you already sent should stay in the conversation history on later requests, whether or not they produced an update. They are one-turn reminders, sent as turn-scoped system messages (in beta), but leaving them in place is what keeps the prompt cache and preserved thinking intact.